**Decision guide: which part of Dx Reporting fits the task?**

Dx Reporting, a Claude marketplace plugin for DevExpress XtraReports, includes six skills, an agent called DevExpress Report Designer Expert, and a connector called Dxdocs whose connection goes to api.devexpress.com. The questions below match a task to a skill.

**Is the host an ASP.NET Core MVC or Razor Pages application?** Choose `devexpress-reports-aspnetcore`. It handles integration of the Report Viewer and Report Designer, from registering client assets to setting up Program.cs with `AddDevExpressControls` and `ConfigureReportingServices`.

**Is the host a WinForms application?** Choose `devexpress-reports-winforms`. When users need the built-in End-User Report Designer, the skill covers opening it with `ReportDesignTool`. When they need a report viewer or print preview, it covers showing one with `ReportPrintTool`.

**Is the host a Blazor or WPF application?** Each of these frameworks has its own skill, `devexpress-reports-blazor` and `devexpress-reports-wpf` respectively.

**Does the change belong in a `*.Designer.cs` file?** Choose `devexpress-visual-studio-rider-report-design`, which is meant for XtraReport layout code in Visual Studio and JetBrains Rider. Writing and editing those files, the `InitializeComponent` structure, bands and controls are all within its scope. The DevExpress Report Designer Expert agent works on layouts in the same two environments.

**Is the report built in code with the XtraReports runtime API?** Choose the remaining skill, `devexpress-reports-core`.